**An environment variable printed by accident**

While setting up a project through the Claude API bash tool (`bash_20250124`), Claude might request an `echo` command whose output turns out to include an access token. The application captures that text first, and Claude sees it only after the application returns it in a `tool_result` block. That gap lets the application scrub the token, along with any other credential or secret, from the text it forwards. This practice is called redacting the output.